**The deprecated `max_thinking_tokens` option**

`max_thinking_tokens` is an option that version 0.1.6 of the Python Claude Agent SDK added to control the maximum number of tokens allocated to Claude's internal reasoning process. It allowed fine-tuning of the balance between response quality and token usage. Version 0.1.36 deprecated it and introduced the `thinking` field on `ClaudeAgentOptions`, which takes precedence over `max_thinking_tokens`.